**How do I pick up new messages in sessions I've already synced?**

*Our job pulls Compliance API local session transcripts, but users keep adding to old conversations. What's the right incremental approach?*

Poll the local session list (Claude Enterprise only) with `updated_at.gte`, which selects sessions whose last inference call is at or after a given time, and make consecutive windows overlap. Set each run's bound a few minutes earlier than the start time of the previous run. If that run started at 14:00 UTC:

```bash
curl --fail-with-body -sS -G \
  "https://api.anthropic.com/v1/compliance/apps/sessions/local" \
  -H "x-api-key: $ANTHROPIC_COMPLIANCE_ACCESS_KEY" \
  -H "anthropic-version: 2026-10-21" \
  --data-urlencode "updated_at.gte=2026-07-09T13:55:00Z" \
  --data-urlencode "limit=100"
```

The overlap produces repeats, so follow three steps. Deduplicate the returned sessions on `id`. Fetch each transcript again from `GET /v1/compliance/apps/sessions/local/{session_id}/messages`. Finally, deduplicate the messages on their own `id`.